**Which token in a Claude sign-in lasts one hour?**

A developer adding sign-in with Claude (currently in beta) to an app will see a token with a 1-hour lifetime come back from the token request, next to `expires_in` set to `3600` and `token_type` set to `Bearer`. That token is the `access_token`, and the sign-in flow has no use for it: details about the person come from the ID token instead. To see which scopes were granted, the app reads the `scope` field of the same response.